The Canva, Notion and Linear Connectors are examples of Claude integrations powered by the Model Context Protocol (MCP). As Anthropic described them in October 2025, the Canva Connector allows Claude to generate new designs directly within Canva, using the tools that Canva provides. With the Notion and Linear Connectors, Claude can access a user's pages in Notion and use them to update tickets in Linear, which turns unstructured context into organized tickets.